A 400 error that appears after an application adds the `wait_20261101` tool, or after it marks a `tool_result` block with `status: "running"`, can come from the choice of Claude model. Both elements belong to async tools, which let a slow tool's result arrive after an immediate reply. A model that lacks the feature rejects either one. Such a model shows `false` for `async_tools.supported` in its `capabilities` object from the Models API.